`scripts/package_skill.py` is the command that the skill-creator guide, kept in the plugin-dev plugin of anthropics/claude-plugins-official, gives for packaging a skill. A skill is a folder with a SKILL.md file and optional resources that extend Claude's capabilities. The script's first argument is the path to that skill folder:

```bash
scripts/package_skill.py <path/to/skill-folder>
```

A second argument, which is optional, specifies an output directory. The guide's example uses `./dist`:

```bash
scripts/package_skill.py <path/to/skill-folder> ./dist
```